If the **Google Cloud Storage** choice can't be selected in the Claude Console, hold off on the setup and reach out to your Anthropic account team first. This check applies on Claude Platform when you plan to keep Sealed Safety Data in your own bucket with Enterprise Frontier Safeguards (beta). To run it, open the Data retention page, make sure **Organization** is the selection at the top, and look under **Connect storage**.